"Applicable deposition rules" is a header field in the outline template of `/deposition-prep`, a skill in the litigation-legal plugin of Anthropic's claude-for-legal repository. It holds FRCP 30 (Federal Rule of Civil Procedure 30), the state rule, the local rule or the standing order that applies, with pinpoint cites. The template attaches a marker to the field, flagging that the rules' currency still has to be verified.

```markdown
**Applicable deposition rules:** [FRCP 30 / state rule / local rule / standing order — with pinpoint cites] `[UNCERTAIN — verify currency]`
```